A secondary school maths tutor is preparing a lesson on a cubic function and wants a picture that shows where the curve meets the horizontal axis and where it peaks and dips. Working those points out by hand and labelling them takes up time she would like to spend on exercises.

Graphing Calculator, a plugin listed in the Claude marketplace at claude.com/marketplace/plugins/graphing-calculator, addresses this need. According to its listing, the user types a formula and gets its graph, with zeros, high and low points and crossings calculated and marked. Zeros are the places where the formula's value is zero, which are the axis points the tutor wants to show. The high and low points are the peaks and dips.

To use it, she opens the listing, selects "Add to Claude", which opens in a new tab, and then types her formula.